A Terraform configuration that cares about one kind of rate limit in an Anthropic workspace, such as web search, can narrow the results with a filter. The accepted filter values are "web_search", "token_count", "skills", "model_group", "files" and "batch". The chosen value goes in `group_type`, a String that may be omitted, on the Anthropic provider's `anthropic_workspace_rate_limits` data source.

```hcl
data "anthropic_workspace_rate_limits" "search" {
  workspace_id = "<workspace ID>"
  group_type   = "web_search"
}
```